**Q: I heard the upgrade headaches were an Opus problem and that Sonnet 5.5 code carries over to Sonnet 5.6 untouched. True?**

No, Sonnet code can break too. At the December 21, 2026 launch of Claude Sonnet 5.6, Anthropic warned that code written for Claude Sonnet 5.5 can break on the new model, for example if it:

- turns thinking off, or
- edits a conversation's system prompt, tools, or earlier messages.

There is also a display change. Claude Sonnet 5.6 delivers thinking summaries after the reasoning ends, so an app that shows them live needs another progress indicator. Anthropic provided a Claude Sonnet 5.6 migration checklist, and you should work through it before changing the model ID to `claude-sonnet-5-6`.